The official Claude Code plugin marketplace, `anthropics/claude-plugins-official` on GitHub, can register itself, but only under narrow conditions. It does so in an interactive terminal session, and even there only when the `strictKnownMarketplaces` allowlist permits it. A `-p` run never registers it, and neither does a terminal attached to a cloud session. For that reason, administrators should register it explicitly in managed settings:

```json
{
  "extraKnownMarketplaces": {
    "claude-plugins-official": {
      "source": { "source": "github", "repo": "anthropics/claude-plugins-official" }
    }
  }
}
```